After a hackathon, a developer has a leftover prototype of a recipe-planning assistant that let teammates connect their organizations and cover its Claude usage. He wants it gone and can't find where to remove it.

The prototype is a Linked billing app, from the Claude Platform OAuth beta, and it is removed in the Claude Console. The steps are:

1. Open the app's **Settings** tab, and either save or discard any unsaved changes.
2. Find **Danger zone** and click **Delete app**.
3. Confirm by clicking **Delete app** again.

A second route starts from the OAuth apps page at https://platform.claude.com/customers/oauth-apps, where the app's row menu includes **Delete**.

Deletion can't be reversed and unlinks every customer, so he should let his teammates know before he confirms.